Key prefixes show what a Claude credential can do with the Compliance API:

* `sk-ant-api01-...` marks a Compliance Access Key, which works with every endpoint except parts of the Safety Cases API.
* `sk-ant-admin01-...` marks a Console Admin API key, which works with the Activity Feed and Safety Cases and also serves the Admin API. For Safety Cases, it must be created while the Safety Cases API is available.
* `sk-ant-api03-...` marks a Claude API key, which calls Claude models and does not work with the Compliance API.